A lender in New York relied on figures that another company's accountants prepared carelessly, and the lender's deputy general counsel asks whether the accountants can be sued even though the lender never hired them. She opens a civil element chart with the claim-chart skill, found in the litigation-legal plugin of Anthropic's claude-for-legal GitHub repository.

For negligent misrepresentation, the skill's baseline is Restatement (Second) of Torts § 552, with justifiable reliance and pecuniary loss. New York adds a hurdle. The skill notes that the state requires contemporaneous privity, or a relationship "so close as to approach that of privity," per *Credit Alliance Corp. v. Arthur Andersen & Co.*, 65 N.Y.2d 536 (1985). For her matter, the evidence about how closely the lender and the accountants dealt with each other belongs on the chart. The chart is a draft for attorney review and does not decide whether the relationship was close enough.